Mechanics at a chain of bike shops photograph worn parts, and the shop's app uploads each picture once and keeps a link to it. The developer hopes to hand Claude that link, and also have Claude open the manufacturer's spec page and run a small script that estimates remaining wear.

The app calls Claude Models on Google Cloud (Google managed), the offering that Google operates within Agent Platform, and it lacks each of those pieces. URL sources for images and documents aren't accepted as input, and the Files API isn't available either. Three server-side tools are also missing: code execution, web fetch, and advisor. The design therefore can't depend on links, uploaded-file references, or those three tools. Tool use itself is supported there, including the web search, bash, text editor, memory, browser use, and computer use tools.